**I'm new to the Zoom Meeting SDK on Electron and I keep second-guessing what comes before what. Is there a recommended start-to-finish sequence?**

There is one in the Meeting SDK skill of the Zoom plugin for Claude, which is kept in the anthropics/knowledge-work-plugins repository. It recommends seven steps at runtime for Electron integrations:

1. Initialize the SDK wrapper.
2. Authenticate with an SDK JWT (a JSON Web Token).
3. Configure meeting parameters and settings controllers.
4. Join or start the meeting.
5. Bind meeting controllers and events.
6. Optionally add raw data and advanced modules.
7. Leave the meeting and release SDK resources cleanly.

Only step six is marked optional. Configuration sits between authentication and joining, and the controller binding follows the join.